**Q: I'm pretty new to Zoom's API. My app has to read and change the settings on a Zoom Phone site. What permissions am I supposed to ask for?**

Zoom expresses these permissions as granular OAuth scopes, short strings tied to specific API endpoints. The Zoom plugin's scopes reference, in Anthropic's `knowledge-work-plugins` repository, lists site settings under the resource name `site_setting`, with one scope per action:

- Get a phone site setting: `phone:read:site_setting`
- Add a site setting: `phone:write:site_setting`
- Update the site setting: `phone:update:site_setting`
- Delete a site setting: `phone:delete:site_setting`

Every one of them is listed with an `:admin` or `:master` suffix and never bare. To read and change a setting, that means pairs such as `phone:read:site_setting:admin` and `phone:update:site_setting:admin`.